**Keeping an MCP server's credentials out of version control**

If a Model Context Protocol (MCP) server's configuration carries credentials that shouldn't be committed, you need Claude Code to store it away from the repository's `.mcp.json`. The same need for a private, single-project entry arises with a personal development server or a configuration you are still experimenting with. For all three, choose local scope, which is the default for `claude mcp add` and can be stated with `--scope local`.